Silence at startup is no proof that Claude Code will still ask before deleting a critical path. Without the `stderr` option, an Agent SDK app never sees the notice, while removals may be running unprompted. Outside that case, three checks apply: is `claude` nested inside another session, can the session enter `bypassPermissions` mode, and was the variable set in the launch environment? Certain sessions, such as background sessions, also start without it. The variable is `CLAUDE_CODE_EVEN_MORE_DANGEROUSLY_SKIP_PERMISSIONS`, available in v2.1.311 or later and meant only for isolated environments with expendable contents.